**Where do I enter the domain for a Linked billing app? And is an `[::1]` redirect going to be a problem?**

The domain comes from the homepage that you set for the app. Linked billing, part of the Claude Platform OAuth beta, takes the homepage's hostname and drops a leading `www.` if there is one. A homepage at `https://www.example.com` therefore gives the app the domain `example.com`.

Your `[::1]` redirect URI is fine. It's one of three hosts that count as local, along with `localhost` and `127.0.0.1`. Redirect URIs on any of those don't have to be on the homepage's domain.